Developers on Claude Platform on AWS, Claude in Microsoft Foundry, or Claude Models on Google Cloud (Anthropic managed) had access to the same public beta as developers on the native Claude Platform, as of November 2, 2026. Anthropic's announcement that day listed all four for a Messages API feature that removes the need to resend full conversation history. The feature was message threads.